Thousands of legal teams, from those at Fortune 500 companies to those at leading technology firms, are served by the legal AI company Wordsmith, according to Anthropic's case study on its use of Claude. The person who founded the business worked as a lawyer and then became a CTO. That founder is Ross McNairn, who leads Wordsmith as its CEO.